**Is archiving a workspace reversible?**

*We want to shelve a team's workspace in our Claude Console organization for a quarter. I assume "archive" just hides it and I can bring it back with the keys still working?*

That assumption would break things. Archiving a workspace is permanent, and it revokes every API key in that workspace. The Admin API call in the Python SDK (`anthropic>=1.1.0`) is:

```python
archived = client.beta.organization.workspaces.archive(workspace.id)
print(archived.name, archived.archived_at)
```

Double-check `workspace.name` before running this against a real organization. If you only want to pause access, deactivate the keys with `client.beta.organization.api_keys.update(key.id, status="inactive")`. A deactivated key starts failing requests immediately, but setting `status="active"` turns it back on.